**Finding the RBAC roles for a connector (Anthropic TypeScript SDK, beta)**

Starting from a connector ID, an organization can get the role-based access control (RBAC) roles for that connector with GET /v1/organizations/connectors/{connector_id}/rbac_roles. The Anthropic TypeScript SDK delivers them as a `BetaConnectorRBACRolesPageCursor`. The call sits beneath `connectors`, separate from `client.beta.organization.rbacRoles`, and its full beta name is `client.beta.organization.connectors.rbacRoles.list`.

```ts
const roles = await client.beta.organization.connectors.rbacRoles.list(connectorID, { ...params });
```